TinyFish, the cloud browser plugin in the Claude marketplace, manages its cloud browser sessions with three tools: `create_browser_session`, `list_browser_sessions` and `close_browser_session`. Its tool list also contains four further entries outside the search, automation and monitoring groups, namely `get_search_usage`, `list_fetch_usage`, `get_wallet` and `guide_next_step`.